A documentary logging tool summarizes footage for production companies, and a long shoot takes most of a day to process. The developer's stopgap is to email the producer a new approval link whenever the company's credential dies.

That credential is the customer's access token from Linked billing, the Claude Platform beta in which customers pay through their own Claude organization. It can bill only that customer and expires within 1 hour. A refresh token removes the emails: it gets new access tokens without asking the customer again. The developer turns on **Offline access** on the app's **Permissions** tab and requests `billing:attribution offline_access` at approval. Companies that are already linked must approve again.

If the back end billed only with the operator service account's own credential, naming each customer's user profile, **Offline access** would stay off.